**Where a plugin option can go in an MCP server's header setup**

No shell parses the `headers` field of an MCP server in a Claude Code plugin, which makes it a safe place for a `${user_config.KEY}` plugin option reference. When a helper script needs the value itself, the script can read it directly, for example from an environment variable that the server's `"env"` block sets. Either approach clears the error Claude Code gives when the reference sits in a command whose substituted string would be passed to a shell, namely the server's `headersHelper`.